**Headers added by `forward_user_identity: true`**

Setting `forward_user_identity: true` on a Claude apps gateway upstream (a proxy you run, listed as `provider: anthropic` in `gateway.yaml`) makes the gateway add these headers to every request it forwards there:

| Header | Value |
| - | - |
| `x-litellm-end-user-id` | The developer's email, when the identity provider (IdP) supplied one |
| `x-claude-gateway-user-id` | The developer's IdP subject, from the token's `sub` claim |
| `x-claude-gateway-user-email` | The developer's email, when the IdP supplied one |

The gateway needs Claude Code v2.1.233 or later for this.